Create Agent, an endpoint of the Managed Agents beta, has example calls for the Claude API, Claude Platform on AWS and Google Cloud (Anthropic managed). All three send an identical JSON body along with `anthropic-version: 2026-10-21` and `anthropic-beta: managed-agents-2026-04-01`. The differences are limited to the URL, the authentication method and how the workspace is specified. The Claude API call uses an API key as a bearer token, the AWS call uses SigV4 signing, and the Google Cloud call uses a `gcloud` access token.